**Q:** We're on Claude Desktop on third-party (3P) 20.3155.0, and nobody set `artifactsEmbeddedVideosEnabled` to `false`. Still, a YouTube link pasted on a slide shows up as a plain link. What else could cause that?

**A:** That key isn't the only control. A slide also links to the video instead of playing it in three other cases:

- `disableNonessentialServices` is `true`. Design and Slides still work with that setting on, but without videos.
- Your organization is HIPAA-ready, which applies to organizations on the Enterprise Admin Console.
- You use Claude for Government, where videos are off by default.